**Edit-style verbs in the QuickDesign UGC video pipeline**

`Edit @Image1: ...` is the prompt form that the QuickDesign skill's UGC video pipeline tells Claude to use when it changes an avatar's reference image with the nano-banana-2 image model. The skill belongs to the quickdesign plugin in anthropics/claude-plugins-community, and `@Image1` is a label that points to the reference image. The form to avoid is compose-style wording such as `Compose a vertical 9:16 frame...`. According to the pipeline, that wording makes nano-banana-2 regenerate a fresh AI-look image, which loses the avatar's lighting, grain and lo-fi authenticity.